**The `hillclimb` loop applied to dropped thinking**

`hillclimb` is the `/claude-api` subcommand whose loop can drive preserved-thinking fixes, provided the project has an eval. The metric is the drop count. Each round introduces exactly one change, measures it, and then retains or undoes it. Preserved thinking is the Claude API check, on models such as Claude Mythos 5.2 and Opus 5.5+, that costs a conversation its later `thinking` blocks when previously sent content is edited.